Whether a fast request needs a beta flag depends on the Opus version. With Claude Opus 5.5 it needs none, and the price is $8 / $40. With Claude Opus 5 a Messages API request has to send `fast-mode-2026-02-01`, the price is $10 / $50, and access is a research preview on the first-party Claude API. Both cases are the same Claude Platform feature, fast mode.